Structured outputs on the Claude Developer Platform is aimed at applications and agents where accuracy is critical, and Anthropic names three such cases. The first is data extraction when downstream systems rely on error-free, consistent formats. The second is multi-agent architectures, where consistent communication between agents is critical for a performant, stable experience. The third is complex search tools, where multiple search fields must be filled in accurately and conform to specific patterns.